Adding up all the zeros in a Claude eval hides an important difference when some came from the model declining a request and others came from the model failing at the task. Treating the declined requests as errors is also wrong, since declining is an outcome that the eval grades. The way to handle these cases is to record refusals as their own metric, which keeps refusal-zeros apart from capability-zeros in the reported numbers.